**I figured I could swap the model or rewrite the system prompt partway through my Claude Managed Agents session on Bedrock by sending a new `agent` object. Is that right?**

No. On Amazon Bedrock, the beta Update Session endpoint (`POST /anthropic/v1/sessions/{session_id}`) lets the `agent` body parameter change just two things mid-session: `tools` and `mcp_servers`. Those are the agent's tool list and its list of MCP (Model Context Protocol) servers. Nothing else in the agent configuration, including the model and the system prompt, is updatable this way. Timing matters too: the session must not be running when you update the agent configuration. If your client code sends `"agent": null`, the endpoint handles it exactly as though you had left `agent` out of the request.